**Q: Can an MCP contributor be fast-tracked past the minimum time for a role?**

Yes, but only as a formal exception. SEP-2148, "MCP Contributor Ladder" (created 2026-01-15, status Final), sets minimum timelines for advancing through the Model Context Protocol project's roles, such as 6+ months as a Member before a Maintainer nomination. An exception to a minimum requires two things: explicit approval from Core Maintainers and a documented rationale. A sponsor's endorsement alone does not waive the timeline. The minimums serve security and trust-building, since rapid privilege escalation raises security risk and behavior patterns take time to become visible. This describes the process as accepted in SEP-2148, which does not reflect changes made after it was finalized.